**Python example of a Managed Agents agent with an advisor model, please.**

Pass a `multiagent` block when you create the agent with the Python SDK. An advisor is a model that the session's primary thread can consult mid-turn for guidance. Here `claude-sonnet-5` implements backend features and `claude-opus-5-6` advises it:

```python
agent = client.beta.agents.create(
    name="Backend engineer",
    model="claude-sonnet-5",
    system="You implement backend features end to end. Consult the advisor before major backend design decisions.",
    multiagent={
        "type": "multiagent_20261001",
        "advisor": {"type": "enabled", "model": "claude-opus-5-6"},
    },
)
print(agent.id)
```

The system prompt names the moments when consulting makes sense. Since only `advisor` is set, `subagents` and `workflows` remain enabled by default. Claude Managed Agents is in beta, and Amazon Bedrock supports neither advisor models nor the `multiagent_20261001` type.